**Verifying where members will sign in**

With OAuth, the MCP (Model Context Protocol) server picks the sign-in page that members land on, so the address of a Claude for Government connector has to be precisely right. Sign-in may also take place away from the server, as it does once a tenant ID is entered for a Microsoft Entra app; in that case the administrator is shown two addresses, the sign-in one and the server's. The prompt for this check is a confirmation checkbox on the last step, displayed for both **OAuth (pre-registered app)** and **OAuth (members sign in)**.